**`service_accounts.create()` and `federation.issuers.create()` together (Python)**

These two Claude Admin API methods produce the objects that a workload identity federation rule later refers to. `service_accounts.create()` makes a service account from a `name` and an `organization_role`. `federation.issuers.create()` makes an issuer from a `name`, an `issuer_url` and a `jwks` setting; for GitHub Actions the URL is `https://token.actions.githubusercontent.com` and `jwks` is `{"type": "discovery"}`. Neither method accepts an API key, and both need an `org:admin` OAuth token.

```python
sa = client.beta.organization.service_accounts.create(
    name="inference-worker", organization_role="developer"
)
issuer = client.beta.organization.federation.issuers.create(
    name="github-actions",
    issuer_url="https://token.actions.githubusercontent.com",
    jwks={"type": "discovery"},
)
```